Sales, shopping carts, outbound clicks and search engine data are all available as data-mining exports that Claude can look through in a Eulerian Technologies account. Tools whose names begin with `mcp_analytics_datamining_` serve this work, among them `mcp_analytics_datamining_outbound_clicks`, `mcp_analytics_datamining_shopping_carts`, `mcp_analytics_datamining_internal_searchengine_request` and `mcp_analytics_datamining_sales`. All four appear in the tool list of the Eulerian Marketing Platform MCP on the Claude marketplace.